To get builds passing, someone at a farm-sensor analytics company gave the release pipeline `AnthropicFullAccess`, the managed policy that grants `aws-external-anthropic:*`. The pipeline only sets up, changes and retires workspaces on Claude Platform on AWS, yet its role can now also send prompts to models.

A provisioning-automation IAM policy fits this job. It lets a CI/CD role create and manage workspaces with no inference permissions. The policy allows five actions in the `aws-external-anthropic` namespace:

- `CreateWorkspace`
- `GetWorkspace`
- `ListWorkspaces`
- `UpdateWorkspace`
- `ArchiveWorkspace`

`CreateInference` and `CreateBatchInference` are absent from the list, so this policy authorizes neither synchronous nor batch model calls. The statement uses `Resource: "*"`, because `CreateWorkspace` and `ListWorkspaces` are account-scoped and a workspace ARN has no effect on them. The developer detaches `AnthropicFullAccess` and attaches this custom policy in its place.